A project created from the design-system folder keeps reference material attached across pattern consistency audits in Claude Cowork. These audits have Claude find existing surfaces that already solve a design problem before a new pattern is proposed. With the project in place, the component inventory and the ownership map (such as `component-inventory.md` and `surface-ownership.csv`) stay available for every audit that Claude runs.